**Glossary: the records inside a customer's Enterprise Frontier Safeguards bucket**

These terms apply when a platform uses Enterprise Frontier Safeguards (EFS) and one of its customers holds the storage bucket.

**Customer's own bucket.** Storage that the customer holds instead of the platform. It can be in Amazon S3 or in Google Cloud Storage.

**Sealed Safety Data.** The encrypted store of the platform's prompts and instructions from that customer's traffic. It sits in the customer's bucket, but the customer's team can't read it. Sealing doesn't hide all of that text, because part of it also shows up in the two readable record types below.

**Safety Case.** A record that the customer's team can read and is the one to review when the customer holds the bucket. Safety Cases show part of the platform's prompt and instruction text.

**Transcript.** A readable copy of prompts and responses, open to the customer's team. The bucket doesn't get one for every request: a Transcript arrives only for a request that leads to a Safety Case.

**Omitted from Transcripts.** On Claude Platform, four items never appear in a Transcript:

1. The platform's system prompt
2. Tool definitions
3. MCP server definitions
4. Output schemas

The omission covers what the Transcript displays and doesn't guarantee secrecy. A customer who both holds the bucket and sends requests might still infer text that the platform adds to those requests, the system prompt and tool definitions among it.